**My request failed on an expired Claude file, so it's gone for good, right?**

*I tested expiry in Java: uploaded with `expiresInSeconds`, waited, sent a message, got a failure. I'm taking that as proof the data was erased.*

The test shows less than that. With the Claude Files API, a message that references an expired file fails, which is the behavior you observed. Expiry, however, isn't a guaranteed-deletion control, so the failed message doesn't establish that the file was deleted. Before relying on expiry for data handling, read File expiration at `https://platform.claude.com/docs/en/build-with-claude/files.md`.

In the Java SDK, `expiresInSeconds` on `FileUploadParams` sets when the file expires, counted from the upload, and `client.files().delete(fileId)` is a separate method. The Files API is out of beta; header-free calls need SDK 2.56.0 or later.